**Team briefing: fast mode on the Claude API and in Claude Code, late May 2026**

Fast mode trades money for speed. It is a research preview that produces output tokens significantly faster at premium pricing. Its status varied by model as of May 28, 2026:

| Model | Fast mode status |
|---|---|
| Claude Opus 4.6 | Deprecated May 28, 2026; removal about 30 days later |
| Claude Opus 4.7 | Supported since May 12, 2026 |
| Claude Opus 4.8 | Launched as a research preview, Claude API only |

Anyone still using fast mode on Claude Opus 4.6 should migrate to either newer model. For Claude Opus 4.7, the API request includes the `fast-mode-2026-02-01` beta header and these body fields:

```json
{
  "model": "claude-opus-4-7",
  "speed": "fast"
}
```

At the time Claude Opus 4.7 gained support, its fast mode pricing, rate limits, and waitlist access were the same as for Claude Opus 4.6 fast mode.

Claude Code users saw three changes on May 28. Max plan users began defaulting to fast mode on Claude Opus 4.8. Auto mode, for long-running tasks, opened to more users. Workflows arrived as a research preview for defining multistep agentic plans and running them.

Speed and effort are separate settings. The effort parameter on Claude Opus 4.8 defaults to `high` everywhere, so a Claude Code session and a Messages API call start from the same effort level. With adaptive thinking enabled, Claude Opus 4.8 reasons only when the turn calls for it, which cuts wasted thinking tokens relative to Claude Opus 4.7 at that same level.